**Container ID while a programmatic call is pending**

The container ID identifies the code execution container in which Claude's code runs, and it arrives in the response's `container` field:

```json
"container": {
  "id": "container_xyz789",
  "expires_at": "2026-01-20T14:30:00Z"
}
```

In programmatic tool calling (`code_execution_20260120` or later), a request that returns a tool result must pass this ID back. With the Python SDK, that means `container="container_xyz789"` in `client.messages.create`. The Claude API rejects a continuation that has pending programmatic calls and no container ID. The `expires_at` value isn't your deadline, because the pending call times out earlier, after about 4 minutes.